The migration finished an hour ago, everyone logged out and back in, and the help desk at a retail chain is still flooded: nobody can use Claude. Daniel, an Owner of the company's Claude Enterprise organization, suspects a sign-on problem.

He should check the org-level spend limit first. A previous admin had set a $0 limit on usage credits to stop extra spending under Standard and Premium seats. That $0 persists when Anthropic migrates an organization to the usage-based Claude Enterprise seat, and the org-level limit then applies to all consumption rather than only usage credits. Users may therefore be blocked immediately after migration. Daniel can find the organization's spend cap in Organization settings → Usage, and as an Owner he can raise it. SSO configuration is unaffected by the seat change.